**How VTT and SRT output differ in a Zoom RTMS transcript**

A header, a punctuation mark and a counter are what set the two caption formats apart when a Zoom transcript is written as both VTT and SRT. Only the VTT file is initialized with `WEBVTT\n\n`. Its times read HH:MM:SS.mmm, while SRT times put a comma where the period was. Only SRT places a number before each timed entry, counting up from 1. What they share is the ` --> ` separator between start and end. These rules are implemented in the multi-format transcript example of the RTMS skill in the partner-built Zoom plugin.

```javascript
fs.writeFileSync(`${baseDir}/transcript.vtt`, 'WEBVTT\n\n');
let srtIndex = 1;

function formatSrtTimestamp(ms) {
  return formatVttTimestamp(ms).replace('.', ',');
}
```